**No events for a script's new tool calls after a stop**

An open script may try to use a tool after the turn stopped, while your event log shows nothing for that call. With async tools in Claude Managed Agents (beta), a new call that fails after a stop has no event. On the primary thread, just two stops produce such failures. If the failing ends once the agent answers without refusing, the stop was a refusal. The only other stop with this effect is the budget.